A success code from the join call is not enough to count a bot as joined in the retry pattern of the Zoom plugin's Linux transcription bot guide (anthropics/knowledge-work-plugins). `meeting_service->Join(join_param)` has to return `SDKERR_SUCCESS`, and a second function has to return true as well. If either condition fails, the attempt is unsuccessful and `joinMeetingWithRetry` tries again while attempts remain. The second function, joined to the first test with `&&`, is `waitForJoinCallback()`.

```cpp
if (err == SDKERR_SUCCESS && waitForJoinCallback()) {
```